A contributor to Model Context Protocol (MCP) tooling is tired of spotting badly formed tool names by eye during reviews. He wonders at what point a check could run automatically, and whether the naming proposal had a view.

SEP-986, the MCP proposal on tool name format created on 2025-07-16, sketched a possible reference implementation. The MCP core library could be updated to enforce the tool name validation rules at registration time, the moment a tool is registered. Existing tools could be updated to provide aliases for their new conforming names, with warnings for deprecated formats. Example code and migration scripts could be included in the MCP repository.

These were suggestions, and SEP-986 does not say that they were built. It is a Final, historical record, so he should take authoritative requirements from the current MCP specification and its changelog.